A network administrator at a manufacturing company receives a ticket from an embedded-systems developer with this Claude Code message pasted in: `This sign-in renews at https://platform.claude.com, even with ANTHROPIC_BASE_URL set. Allow it on your network`. The administrator had assumed the LLM gateway address in `ANTHROPIC_BASE_URL` was the only host Claude Code needed.

The developer signed in without an API key, and Claude Code renews that kind of sign-in at `platform.claude.com` even when a gateway is configured. The message appears because Claude Code can't reach that host.

The direct fix is to allow `platform.claude.com` on the network. Where that isn't possible, the developer can set a credential the gateway accepts, and it overrides the sign-in.